**Which Claude Code version asks the server to review auto mode actions**

Claude Code v2.1.271 is enough for an interactive terminal session on a Pro, Max, Ultra, or Team plan to ask the server to check auto mode actions over a direct Anthropic API connection. The same kind of session on an Enterprise plan or a Claude API account needs v2.1.278 or later, as do `-p` runs and VS Code extension sessions. Agent SDK and desktop app sessions have the highest floor, v2.1.281. The capability these versions unlock is server-side classifier review, which reaches directly connected sessions as Anthropic rolls it out.